**I'm porting an agent from Python to Ruby. What's the Ruby counterpart of `BetaAbstractMemoryTool`?**

There isn't one. Anthropic's Ruby and Go SDKs have no helper for Claude's memory tool, so you run the tool-use loop in your own code:

1. Send a request whose `tools` list contains `{"type": "memory_20250818", "name": "memory"}`.
2. When Claude's reply ends with a `tool_use` block asking for a memory operation, such as a `view` of `/memories`, run that operation against your storage.
3. Put the outcome in a `tool_result` block.
4. Send the conversation back so Claude can continue.

PHP is a little different: you write a handler closure and wrap it in the SDK's generic `BetaRunnableTool`. Dedicated memory helpers exist in Python, TypeScript, C# and Java. In every language, the handler must reject paths outside `/memories`.